If the Salesforce host entered for Claude Tag needs changing after setup, searching for the original **Allowed websites** label won't find it, because editing uses another name. Open **Organization settings > Claude Tag > Claude's connectors** and click **Salesforce**. Find the credential in the **Access from** table, open its row menu, and choose **Edit**. The host sits under **Allowed hosts** in the **Edit connection** dialog, and **Save** applies the new value.